The backend of a customer-support chatbot already stores a working key for generating replies with Claude. When the developer adds a script that reads audit data from `/v1/compliance/*`, he reuses that key, and the calls don't authenticate.

He is using the wrong kind of credential. A regular Claude API key authenticates calls to Claude models on the Claude API and does not work for the Compliance API. The prefix shows which type a key is:

| Key | Prefix | Works for `/v1/compliance/*` |
| --- | --- | --- |
| Claude API key | `sk-ant-api03-...` | No |
| Compliance Access Key | `sk-ant-api01-...` | Yes |
| Admin API key | `sk-ant-admin01-...` | Yes |

The chatbot keeps its `sk-ant-api03-...` key for model calls, and the script gets a separate one. A Compliance Access Key, created in claude.ai, is for full Compliance API access. An Admin API key, created in Claude Console, is for Activity Feed access.